# Migration note: Sonnet 4.6 in Claude Code on Pro, Max, and Ultra plans

**What changed.** On December 17, 2026, Anthropic removed Sonnet 4.6 from the model list for the Pro, Max, and Ultra plans.

**Keeping Sonnet 4.6.** If you are on one of these plans and can't select Sonnet 4.6 with the `/model` command, name it when you start the session:

```bash
claude --model claude-sonnet-4-6
```

**What can happen to a saved setting.** When Sonnet 4.6 is saved as the model in your Claude Code user settings, Claude Code might change that setting to `sonnet`. That value is an alias, a short name that selects Sonnet without fixing a version number, and on the Anthropic API it gives Sonnet 5.6. After the change, the next terminal start shows a notice along these lines:

```text
Your default is now Sonnet 5.6, as 4.6 left the model list
```

**What it means for the `[1m]` aliases.** The `sonnet[1m]` alias gives Sonnet a 1 million token context window when `sonnet` resolves to Sonnet 4.6. Once `sonnet` resolves to Sonnet 5 or later, the suffix has no effect, because those models have a native 1M window. A person whose `sonnet` alias now gives Sonnet 5.6 therefore gains nothing from adding `[1m]`. The Opus counterpart follows the same rule: `opus[1m]` gives Opus a 1 million token window for long sessions, and it has no effect when `opus` already resolves to Opus 4.7 or later.